**We use Claude Platform on AWS and have standardized on `claude-sonnet-5-6`. Is Managed Agents an option for us, and does it need a special header?**

Yes to both. Claude Managed Agents is in beta, and its beta header is `managed-agents-2026-04-01`. The beta is available on three platforms: the Claude API, Claude Platform on AWS, and Claude Models on Google Cloud (Anthropic managed).

`claude-sonnet-5-6` is a supported model. Support spans five families, so you could switch later:

| Family | Example model ID |
| --- | --- |
| Fable | `claude-fable-5-2` |
| Mythos | `claude-mythos-5-2` |
| Opus | `claude-opus-5-6` |
| Sonnet | `claude-sonnet-5-6` |
| Haiku | `claude-haiku-5-5`, `claude-haiku-4-5-20251001` |

Those IDs are examples, and further versions such as `claude-opus-4-8` and `claude-sonnet-4-6` are supported too.